Get Skill Version is the Claude API endpoint that retrieves a single version of a skill. It is a GET request whose path carries two values: `skill_id`, which identifies the skill, and `version`, which identifies the version of that skill to fetch. A successful call returns a `SkillVersion` object.

```
GET /v1/skills/{skill_id}/versions/{version}
```